If an observability platform holds no Claude API spans for an afternoon when its endpoint was switched off, turning export back on won't fill in those hours. New spans begin to flow about a minute after **Enable** is clicked, and the earlier ones never arrive. This follows from how the API treats an OpenTelemetry destination in the **Disabled** state: spans meant for it are discarded, with no backfill later.